An organization can switch off direct messages with Claude Tag in Slack for everyone, and doing so blocks group DMs along with one-to-one DMs. Users then have two options: work with Claude in a channel, or ask someone with the Owner role in the Claude organization to re-enable DMs. Anyone who messages Claude directly, or mentions it in a group DM, while this is in effect sees "Your Claude admin has disabled sending direct messages to Claude."